**MCP credentials: matched by URL, refreshed automatically**

An MCP credential in Claude Managed Agents is a secret kept in a vault for one of the MCP servers that an agent declares, added through `vaults.credentials.create()`. Two behaviors define it. The platform pairs it with its server by the server's URL, so the URL is what links the stored secret to the server in the agent config. MCP credentials also auto-refresh, and like all vault credentials they are write-only.